Imani is a backend developer who reads up on storage design out of habit. Before letting Claude remember her account on a stock photo site, she wants to know whether credentials sit in a database as plain text and who has the keys.

Claude's saved logins, a beta feature rolling out gradually on Pro, Max, and Ultra plans in the US, encrypt every stored password both in transit and at rest. The at-rest cipher is AES-256-GCM. Keys aren't shared across entries: each login gets a key of its own, and Anthropic holds it. Usernames are encrypted too, with an Anthropic-held key, and Anthropic can see the site and username.

If Imani picks "Ask every time," the password gains a second AES-256-GCM lock, using a key that her passkey unlocks and that Anthropic doesn't hold.